Elena is the Primary Owner of a health insurer's HIPAA-ready Claude Enterprise plan. Her engineers can't reach Claude Fable 5 in Claude Code because zero data retention (ZDR) is enabled, and she has drafted a plan for a second organization without ZDR just for them. She may not need it. On a HIPAA-ready Enterprise plan, the Primary Owner can apply the HIPAA configuration to Claude Code (local mode) and Cowork (local mode) instead of setting up a separate non-ZDR organization. With that configuration replacing ZDR, both products run under standard retention, which Covered Models such as Claude Fable 5 need because they require 30-day data retention, and the use is covered under Anthropic's Business Associate Agreement (BAA). The order of steps matters: her Anthropic account team turns the configuration on first, and then Elena applies it.